**Thinking blocks entering a Claude Sonnet 5.6 conversation**

Thinking blocks carry a model's reasoning inside the conversation history. Claude Sonnet 5.6 can use reasoning from three groups of models only: Claude Sonnet 5.5 or earlier, Claude Opus 5.5 or earlier, and Claude Haiku 5.5 or earlier. Whenever a router, rollback or fallback hands a conversation to a different model, the API removes whichever blocks the receiving model can't read and charges nothing for them. The application's part is to continue sending the complete history.